**Finding events, including Third Bridge events, through a Claude plugin**

Live events are one of the data types that Aiera's financial data APIs include, and the tool to use depends on the kind of event. Third Bridge events are handled by their own two tools, `find_third_bridge_events` and `get_third_bridge_event`. Events in general are handled by three others: `find_events`, `get_event` and `get_upcoming_events`. Together these five are part of the Aiera plugin in the Claude marketplace.